The effort parameter of the Claude API trades Claude's intelligence against token spend, and on Claude Sonnet 5 it also influences how much the model uses tools. At the `high` and `xhigh` settings, Claude Sonnet 5 shows substantially more tool usage in agentic search and in coding. `high` is the model's default effort level, while `xhigh` (extra high) is the setting recommended for the hardest coding and agentic work.